`structural-term-cognate` is a flag that the `/claim-chart` skill in Anthropic's claude-for-legal repository has Claude record in `_constructions` when a patent claim element recites a structural noun with a common cognate, a near-synonym, in the field's prior art. The row then defaults to `literal-construction-dependent` rather than `literal`, unless the specification expressly defines the term or an existing Markman (claim-construction) order forecloses the ambiguity. The skill says such terms are the most commonly disputed at Markman. An attorney can demote the row to `literal` after an order or a specification definition forecloses the ambiguity.